A React Native app on Zoom Video SDK initializes first, sets up its event listeners next, and then joins the session. After the join it works through the helpers, then leaves, and finally cleans up. Written as init -> listeners -> join -> helpers -> leave -> cleanup, this order is the lifecycle given by the zoom-video-sdk-react-native skill in the Zoom plugin of anthropics/knowledge-work-plugins.